Replacing an expired access token by hand has become a chore for Aiko, the lone developer at a nonprofit. Her MCP server's OAuth credential supports renewal, and she would like to turn that on for a credential that Terraform already manages.

The Anthropic Terraform provider covers this in the `anthropic_beta_vault_credential` resource. The optional `auth.mcp_oauth.refresh` block holds the refresh token configuration for a credential that supports token refresh. It includes a refresh token that the API uses to get a new access token when the current one expires.

One condition matters for Aiko: the block cannot be added or removed in place. Configuring `refresh` on her existing credential destroys the resource and re-creates it. The same applies in the other direction, so deleting `refresh` from the configuration later also replaces the credential. A credential created with `refresh` from the beginning avoids the first of these replacements.